"Organic Turbulence" and "Field Dynamics" are two example philosophies in Anthropic's algorithmic-art skill for p5.js art. "Organic Turbulence" treats chaos as constrained by natural law. It uses flow fields driven by layered Perlin noise and thousands of particles whose trails accumulate into density maps; multiple noise octaves create turbulent regions and calm zones, and color comes from velocity and density. "Field Dynamics" makes invisible forces visible. Its vector fields are built from mathematical functions or noise, and its particles are born at edges, flow along field lines, and die at equilibrium or boundaries, with only the traces shown.